A podcast-editing tool lets producers discuss hours of transcripts with Claude, and two teams disagree on where to deploy it: Microsoft Foundry (hosted on Anthropic) or Microsoft Foundry (hosted on Azure). Both want long chats shortened automatically, and the preferred model is Claude Opus 5.6.

Threshold compaction, the beta Messages API feature that summarizes older context at a token threshold, settles the choice, since the two variants cover different models. The Azure-hosted list is shorter. Only the Anthropic-hosted variant lists the Claude Fable models, the Claude Mythos models, Claude Opus 5.6, Claude Opus 4.7, Claude Opus 4.6 and Claude Sonnet 4.6.

Keeping Claude Opus 5.6 therefore means hosting on Anthropic. On Azure hosting, the team would move to a listed model such as Claude Opus 5.5. Either way, requests need the `compact-2026-01-12` beta header and a `compact_20260112` edit.